A suspension has ended, and the developer of a recruiting assistant plans a cleanup job that unfreezes every paused customer record at once.

Only some should be released. In Anthropic's sample refresh code for Linked billing, in the Claude Platform OAuth beta, each connection (the record tying a customer's Claude organization to one of your user profiles) stores a hold flag and a reason. When a suspension ends, clear the flag only if the reason is `invalid_grant`. Leave `lost` holds in place: that refresh token might have been used, and sending it again can end the customer's link.

| Language | Flag | Reason |
|---|---|---|
| Python | `on_hold` | `hold_reason` |
| TypeScript, Java, PHP | `onHold` | `holdReason` |
| C#, Go | `OnHold` | `HoldReason` |

A cleanup job in Go, for example, clears `OnHold` only where `HoldReason` is `invalid_grant`.